# How to tell whether a line in anthropic-sdk-typescript is generated

Most of the anthropics/anthropic-sdk-typescript repository is generated from the OpenAPI spec, with hand-written code on top. Generated files have no marker comment, and many of them hold hand-written methods, imports and whole blocks, so the path of a file won't tell you who owns a line. The repository's `CLAUDE.md` asks contributors to check before changing one, using git history. The procedure belongs to a set of language-independent rules whose text is also carried by the SDKs for this API in other languages.

1. Find the latest generator SHA. Commits that the generator produced carry a `Stainless-Generated-From: <sha>` trailer, and hand-written commits have none. The SHA is the generator's own output for that commit, free of hand-written code.

```sh
git log -1 --grep='^Stainless-Generated-From: ' --format='%(trailers:key=Stainless-Generated-From,valueonly)'
```

2. Fetch that commit.

```sh
git fetch origin <sha>
```

3. Diff your file against it.

```sh
git diff <sha> -- <path>
```

4. Read the result. Lines that show up only on your side are hand-written. If your target line is in the generated commit, the fix probably belongs in the generator.

5. Weigh the conflict risk. Fresh generator output is merged with hand edits, so your edit survives regeneration but can conflict with it. Altering lines the generator writes, such as a method's parameters or its request building, is likely to conflict at the next spec change. Adding a new file, a new method or a block in a method body is usually fine, even a large one. When you resolve a conflict with a codegen push, don't restore code the generator removed.

6. Leave ownership unlabeled. Don't add a comment that marks code as hand-written or generated, and delete one if it sits in a block you are already editing.